An event organizer who maintains her conference's website had Claude remove the registration banner once, on the morning after ticket sales closed. The job ran and switched itself off. She's unsure whether to clear it out or leave it for next year's event.

She used a Claude Code cloud scheduled task, formerly a routine and now in research preview, set to run once at a specific future time. To remove it herself, she clicks the task at claude.ai/code/routines, opens the menu next to its name on the detail page, and selects **Delete**.

Leaving it untouched until next year isn't dependable. A scheduled task that turns itself off, such as after a one-off run, and stays off for 30 days may be deleted automatically. If she wants the wording again, the prompt is shown on the detail page, where she can copy it while the task still exists.